The error tracker at a wedding-planning software company groups every "not found" response into one ticket, and the ticket now mixes two unrelated failures. The company offers Enterprise Frontier Safeguards (EFS) to venues and uses Claude Platform organization webhooks to hear about approval changes.

The request that failed tells the two apart:

| Request | Error | Meaning |
| --- | --- | --- |
| Retrieving the user profile named in `data.user_profile_id` of a `user_profile.program_status_updated` event | 404 | That customer's user profile was deleted. |
| Registering the organization webhook endpoint | 403 or 404 | A registration problem, handled with the webhook registration fixes. |

A 404 in the event handler therefore describes one venue's deleted profile. A 403 or 404 during setup concerns the endpoint registration and says nothing about a venue.